**Q: If I set effort to `low` in the Claude API, how many tokens does that cap thinking at? I'd like to know the number so I can plan around it.**

There is no such number. The effort parameter is a behavioral signal to Claude rather than a strict token budget, so a level does not correspond to a fixed cap. A low setting does not switch reasoning off either: given a hard enough problem, the model still thinks, only less than it would at a higher level. Effort remains the right tool for steering reasoning, though. On models where adaptive thinking is available, it is the recommended way to control how deeply Claude thinks. In the Messages API you set it through `output_config.effort`.